**Q: Can I mint one special key for Safety Cases and keep our other new admin keys out of them?**

Not on Claude Platform. Access to the beta Safety Cases API comes from a Console Admin API key, which an organization admin creates once the Compliance API is on, and there are no scopes to select during creation. While the Safety Cases API is available to your organization, every Console Admin API key that you create gets access to it, whatever purpose you had in mind for the key.

You control exposure through people and cleanup instead. Limit who can create these keys, limit who holds them, and delete any Console Admin API keys that you don't need.